A board member suggests that as automated assistants get better, the company can spend less effort supervising them. The chief information officer looks for a peer's view to bring to the meeting. Charlie Flanagan, Chief AI Officer of Balyasny Asset Management, argued the opposite in a September 17, 2026 Anthropic interview. He said the direction of travel is toward more capable agents that take longer-running, multi-step actions, and "That makes governance more important, not less." His recommendation was that every enterprise should be developing a strategy to move toward a hosted-agent model, one that allows enterprise management and enforcement while maximizing the utility of agents for users. At his own firm this meant building BAMAgent, an internal platform for securely deploying agents into approved enterprise workflows.